**Why hasn't my EFS bucket's last-checked time moved?**

*I thought Anthropic checked our Enterprise Frontier Safeguards bucket daily, but the time is stale and the status looks normal. Surely a broken bucket would always flip to "Failed last check"?*

It wouldn't always. The daily check of customer-owned storage for Enterprise Frontier Safeguards (beta) can be inconclusive, and in that case both the status and the last-checked time keep their previous values. They stay put even when the bucket has stopped working, so a normal-looking status with an old time doesn't prove the bucket works.

There is a second exception. A **Draining** bucket, one that a workspace used earlier but none uses now, keeps the **Draining** label even after failing the check.